A project-tracking assistant started a session while the company's ticket system was briefly unreachable. The ticket system recovered minutes later, but the agent in that session still has no tools for reading or filing tickets. The developer keeps waiting for them to return.

The ticket system is attached as an MCP server, and the agent runs on self-hosted Claude Managed Agents. On a self-hosted server, some failed MCP connections aren't retried, so waiting might not bring the missing tools back. A new session might be needed to get them.

Once the ticket system is healthy, the developer can create a fresh session for the same agent and resend the task. The state of the workers is a separate matter, because MCP tools don't need a worker.